Claude Opus 4.6, Claude Opus 4.5 and Claude Sonnet 4.6 offer computer use, Claude's desktop control tool, in beta through the `computer_20251124` tool version, and each request must carry the `computer-use-2025-11-24` header. Six platforms list all three: the Claude API, Claude Models on Google Cloud (Anthropic managed and Google managed), Microsoft Foundry (hosted on Anthropic), Amazon Bedrock (bedrock-runtime) and Claude Platform on AWS. Amazon Bedrock and Microsoft Foundry (hosted on Azure) list none of them. Claude Opus 4.5 is deprecated on Anthropic-operated platforms.